**Code that never requested thinking is now paying for it**

An integration written for a Claude model where thinking is off by default may never mention thinking at all. Point that code at a Claude 5 or later model and reasoning starts without being requested, since thinking is the default there. Those tokens are charged as output, which explains the higher spend. Turning effort down is the fix to try. To see how much it helped, compare `usage.output_tokens_details.thinking_tokens` in Claude API responses from before and after the change.